On his first week at a logistics company, a junior backend engineer hits a failure in the shipment service. A colleague says that a plugin the team installed can walk him through it, but he doesn't know what to type.

He needs the debug skill of the Engineering plugin from Anthropic's knowledge-work-plugins repository on GitHub. Its usage line is:

```
/debug $ARGUMENTS
```

Here `$ARGUMENTS` stands for whatever follows the command. The skill's argument hint is `<error message or problem description>`, so he has two options. He can paste the error message after `/debug`, or he can describe the problem in his own words:

```
/debug this works in staging but not prod
```

Either form starts a structured session that goes through four steps: reproduce, isolate, diagnose and fix.